**Newbie question: what exactly is a `claude_in_chrome` session, and why would we have none?**

Claude in Chrome is a browser extension that lets users talk to Claude in a side panel. The panel exists in more than one version, and the version that runs conversations on the user's machine is the classic side panel. The extension also offers scheduled shortcuts, which are saved prompts that run on a schedule.

Conversations from the classic side panel and from scheduled shortcuts are local sessions. The Compliance API (Claude Enterprise only) returns them from `/v1/compliance/apps/sessions/local` with `product_surface` set to `claude_in_chrome`.

Two conditions stop their capture: HIPAA readiness being enabled for the organization, and zero data retention (ZDR) being in effect for those sessions. Your users' panel conversations may also have run as cloud Cowork sessions or chats, which other endpoints return.